For Claude on Microsoft Foundry, OpenTelemetry tracing applies to the Messages API and is available on all models. It is the only API listed with OpenTelemetry support on that platform, and Managed Agents does not appear alongside it. OpenTelemetry (OTel) is a vendor-neutral standard supported by most observability platforms. A trace is the full record of one request through a system, and a span is one step within it, such as a model request.